Hikers ask a trail-planning app things like "Is the north loop steep, and are dogs allowed?" The park brochure states the dog rule in a paragraph, but steepness appears only in an elevation chart. The developer wonders whether two separate calls are needed, one for words and one for pictures.

A single Messages API request with the brochure as a PDF covers both. With PDF support on the Claude API, each document arrives as a combination of text and page images. When `claude-opus-5-6` writes its reply, it uses the PDF's contents if they are relevant, and it can draw on textual and visual content alike: the paragraph for the dog rule, the chart for the climb.

The brochure goes in a `document` content block, followed by a text block holding the hiker's question. Chart reading is subject to the same limitations as Claude's other vision tasks.